**Moving between reports when evals are tuned concurrently**

A support bot's routing eval and its reply-quality eval might be hill-climbed at the same time with the claude-api skill, each in its own folder beneath `.claude/hillclimb/`. Opening the two reports by path gets tedious, so a single page of links helps. The full viewer generates one when it is given the parent folder and the index flag: `build-report.mjs --index .claude/hillclimb/`. The result is an `index.html` with a link to each child flow's report. A setup that has only the lite builder on disk cannot produce it, because `--index` is a full-viewer feature.